Clio exists at Anthropic in more than one version, and the protections described for each differ. For research and aggregate usage analysis, Clio automatically anonymizes information and gives Anthropic employees no access to raw user conversations or customer-specific data. The separate safety-focused version, used to improve Anthropic's safety systems, produces results that can be linked to individual accounts, and strict access controls restrict those results to a small number of authorized staff.